Fixing a typo in a skill that a Claude Enterprise plugin already ships does not alter the files stored earlier. The corrected files go up in another upload, and the Plugins API keeps them as a separate, unchangeable snapshot next to the old one. Each such snapshot is a plugin version. You can recognize one in an API response by its `type` value of `plugin_version` and its `pluginver_`-prefixed `id`, while its `plugin_id` field names the parent plugin.